**Non-English text turning into question marks on Windows**

If Claude Code on Windows replaced text in a UTF-8 file with a byte order mark (BOM), non-English characters could end up as `?`. Files damaged that way aren't repaired by updating. The January 5, 2027 release, Claude Code 2.1.359, made the problem less likely for later edits by improving the PowerShell guidance that Claude works from.